Grace has taken over purchasing at a plumbing supply distributor that runs on NetSuite. The system already holds a restocking threshold for each part, entered by a predecessor, and she doesn't know whether to rely on them. In the inventory-planner skill of Anthropic's Small Business plugin, NetSuite is the ERP (enterprise resource planning) path for the top end. Its item records carry cost, preferred vendor, lead time and reorder points already set by someone. The skill's instruction is to use the existing reorder points "as context, not as truth," because they are frequently years stale. It regards pointing out where the computed number diverges from the stored one as useful, which for Grace means seeing the parts where the two figures disagree.